An engineering team's workplace assistant hides nearly all of its 200 tools until Claude looks them up. The logs show lookups for the same four everyday tools over and over, and the prompt never says which services the assistant can reach.

Two adjustments to the Claude API's tool search tool setup address this. Tool search loads tools marked `defer_loading: true` only after Claude discovers them. The first adjustment is to keep the 3–5 most frequently used tools non-deferred. Removing `defer_loading: true` from those four puts their definitions in context up front, with no search required.

The second is a system prompt section describing the categories of tools that can be found, which tells Claude what the deferred catalog covers. For this team the line could read:

```text
You can search for tools to interact with Slack, GitHub, and Jira.
```